**Worked example: a customer with their own bucket leaves in two stages**

A platform built on the Claude API serves Larchmont Tools under Enterprise Frontier Safeguards (EFS). Larchmont uses a customer-held bucket and key, both attached to the workspace linked to its user profile.

**Stage one: leaving EFS.** The platform doesn't reroute immediately. It first checks how customers without EFS can be served, since the workspace without EFS is also able to refuse Larchmont's requests when Larchmont's approval ends. It then asks Larchmont, because customers who hold their own bucket are to be asked before their traffic moves. There is a real change to explain: the workspace without EFS won't use Larchmont's bucket or key, and it brings its own storage, retention and Anthropic Human Review settings. After the move, the bucket and key are still attached to the linked workspace.

**Stage two: deleting the profile.** Later, Larchmont leaves the platform. The platform halts all requests that carry Larchmont's user profile ID. One Safety Case is open, so Larchmont responds to it and the platform waits for it to close. Doing this before the linked workspace is archived matters, because archiving detaches the bucket, and a response sent after that might not be read by Anthropic.

Larchmont then asks whether it can shut the bucket down. The platform has it keep the bucket, the key and Anthropic's access to both, and talks to its Anthropic account team before Larchmont removes that access.